**Going back to an earlier point in a Claude turn**

An older resumption token that hasn't expired can still rescue a turn. For example, if the second resuming request of a turn ends without a usable token, you can resend the first resuming request, including its token and blocks, and throw away the later responses. Expect that server tools may execute another time, and note that expiry of the older token closes this path. In Claude Platform's Resumable Messages beta, this approach is called Retry.